**Q: I came across Sandstone while browsing the Claude marketplace. What is it, and who's behind it?**

Sandstone is a system for organizing legal work. In its Claude marketplace listing, it describes itself as "the home for AI-native legal departments, built by legal experts and GCs," where GC stands for general counsel. By Sandstone's own description, the product connects every request, document, company and person tied to legal work into one system. The item on the marketplace is the Sandstone connector, which brings that context into Claude so that a user can work with legal requests from inside a conversation.